**One `tool_result` per `tool_use` in the Claude API**

A `tool_result` block is the answer to a single `tool_use` block, the block in which Claude requests a client tool call. The `user` message that replies to a tool-calling assistant turn has to include one `tool_result` for every `tool_use` block in that turn's content. A tool failure does not remove the requirement. If Claude asked for three calls and one of them failed, the reply still carries three results.